**Q: I pasted a long brief into an AI model and it ignored a key instruction around the halfway point. Is that a known thing, and can I check for it?**

Claude Academy's AI Capabilities and Limitations course calls this risk "lost in the middle": an AI model may miss an important instruction buried in the middle of a long document. You can test for it:

1. Take a longer document, or paste together a few paragraphs of reference material.
2. Bury one specific, important instruction in the middle.
3. Ask a question whose correct answer depends on that instruction, and see whether the model caught it.
4. Move the instruction to the very top and ask again.
5. Compare the two answers.

The comparison shows whether placement affected the result.